# Forum thread: "My firewall denies everything, yet the agent read a web page"

**devon_k:** I run Claude Managed Agents (beta) with `config.type: "self_hosted"`, so tools execute in my container. Outbound traffic from the sandbox is locked down tightly. The agent still quoted a public site. How?

**marguerite:** Look at which tool it called. `web_search` and `web_fetch` never run in your container. They execute on Anthropic's servers whether the environment is `cloud` or `self_hosted`, so your VPC and firewall never see that traffic. Your rules do govern everything that leaves the sandbox itself. To limit the two web tools, switch them off or set `allowed_domains` / `blocked_domains` on each one.

**devon_k:** It was `web_fetch`. A second puzzle: my vault `environment_variable` credential worked in `cloud` and doesn't here.

**marguerite:** That comes from egress ownership too. In `cloud`, the secret is substituted at Anthropic-managed egress. In a self-hosted sandbox the egress is yours, which leaves no place for the substitution, so those credentials are not yet supported. Use MCP credentials, or a host-side custom tool.

**devon_k:** What else did I take on by leaving `cloud`?

**ravi_s:** The container as a whole. Anthropic handles lifecycle, hardening and networking for `cloud` environments, and all three become your job with `self_hosted`. For hardening, start with three steps: run the process as non-root, make the root filesystem read-only, and drop capabilities.

**devon_k:** My image runs as root at the moment. I'll fix that first, then add `allowed_domains` to both web tools.